**Mid-conversation system messages, tool changes and `tool_removal`**

Mid-conversation changes on Claude Sonnet 5.6 come in two kinds. System messages can be added after a conversation has begun, and tools can be changed, the latter in beta. Both are new for code coming from Claude Sonnet 5, 4.6, 4.5 or 4, or from Claude Haiku 4.5. Removal has a dedicated mechanism, the beta `tool_removal` block. Simply omitting a tool from later requests counts as editing earlier turns, and Claude Sonnet 5.6 might go on calling that tool even if the API raises no error.